**Why the `{ "$ref": "#" }` test schema always fails**

`{ "$ref": "#" }` on a required property means each object has to hold another object, so no JSON can match the schema:

```json
{"type": "object", "properties": {"next": {"$ref": "#"}}, "required": ["next"], "additionalProperties": false}
```

That property makes it a test trigger for `schema_enforcement_failed`, the Claude API stop reason for mismatched structured output on models later than Claude 5.5. Use it only for that test, because recursive schemas aren't supported. Streaming or not, `content` comes back empty or with thinking only. Cut-short JSON and strict tool calls (`strict: true`) therefore aren't exercised, and the request is billed as usual.